**When only the customer's token will do**

Is it enough that a customer's profile reads **Linked**? Not once operator-only authentication is off for your app in Claude Platform OAuth linked billing (beta). From then on, each request billed to that customer has to carry their own access token. An expired token calls for a refresh of the OAuth tokens first. A new link is needed in two situations: no refresh token is on hand, or refreshing fails with `invalid_grant`. A request authenticated by your service account alone is refused by the Claude API with `403 user_profile_not_billable`.